**Diagnosing a 400 error after moving from Claude Haiku 4.5**

A request that worked on Claude Haiku 4.5 starts returning 400 after the model ID is changed. Several causes are worth checking. The request may prefill the assistant message, or it may set `top_k`, `top_p`, or `temperature`. It may configure extended thinking manually through `budget_tokens`. It may also return earlier thinking blocks to the API after the `system` prompt, the `tools`, or prior turns were altered. Any one of these can produce that error on Claude Haiku 5.5 (`claude-haiku-5-5`).